An IT administrator at a furniture retailer, Dana, is asked to approve a Model Context Protocol (MCP) server for staff. The requester argues, "It's in the official catalog, so it must be safe."

The Terms of Service of the official MCP Registry say otherwise. The Registry, which is currently in preview, is provided "as is" with no warranties of any kind. Its operators do not guarantee the accuracy, completeness, safety, durability or availability of the Registry, the servers it lists, or Registry Data (the data about servers and their developers). They also state that they are not responsible for any MCP server or for Registry Data.

Dana can use the Registry to find the server, but the terms highly recommend evaluating each MCP server, and its suitability for the intended use case, before deciding to use it.